A game tools programmer has an approved pull request aimed at a feature branch and notices that its passing check has a slightly different name from the one the default branch requires.

That is deliberate in the pull request review crew, Anthropic's `pr-review-crew` quickstart. For a stacked pull request, one that goes into another branch, the crew puts its approval count on a check of its own, `review-crew / people (stacked)`. A pass earned against another branch thus never satisfies the required check `review-crew / people` on the default branch.

There is one exception, a stack that GitHub itself keeps. When GitHub ties the pull request to a stack whose base is the default branch, that branch's required checks apply to every layer, so the crew sets `review-crew / people` there.